An internal developer portal includes a form where engineers register outside tool servers for their agents. Its author wants the form to catch bad input before anything is sent.

In Claude Managed Agents (beta), the MCP connector takes those Model Context Protocol (MCP) servers in the agent's `mcp_servers` array. Each entry defines one connection and has three required fields:

- `type` must be `"url"`.
- `name` has to be unique within the agent and 1–255 characters long.
- `url` is the endpoint of the remote MCP server, up to 2,048 characters.

A valid entry looks like this:

```json
{
  "type": "url",
  "name": "github",
  "url": "https://api.githubcopilot.com/mcp/"
}
```

The form can fix `type` itself and check the two lengths. It needs no token field, since authentication is supplied at session creation. On Amazon Bedrock, AgentCore Gateways replace server URLs.